**Q: I just saved my Enterprise Frontier Safeguards settings on Claude Platform on AWS. How can I tell that data is actually landing in my bucket?**

Run the setup check, which is the last part of configuring Enterprise Frontier Safeguards (EFS, in beta). Send test requests to the workspace, and keep sensitive data out of them. Then look in the bucket you picked under **Sealed Safety Data storage** for new objects under `slab/` or `safeguards-data/slab/`.

That setting controls where Anthropic sends Sealed Safety Data: prompts, responses and model reasoning, encrypted in Anthropic's format. Your team can't read those objects, so their arrival is what you are watching for. They show up once your bucket selection takes effect.